To review a charge and its refund eligibility for a Claude for Android subscription that is no longer active, Claude's Support team needs one of two identifiers. One is the email address of the Google Play account. The other appears on the Google Play receipt, looks like `GPA.xxxx-xxxx-xxxx-xxxxx`, and is called the GPA order number. When the Android subscription is still active, Support first checks eligibility, and including the relevant details in the first message lets the team help with the request.